# The Four Actor Types in `created_by`, Compared

In the Anthropic Terraform provider, the `anthropic_beta_bedrock_agent` resource stands for a Managed Agents agent on Amazon Bedrock. Its `created_by` attribute contains four nested attributes, one for each kind of actor: `iam_user_actor`, `person_actor`, `role_actor` and `root_user_actor`. All four are read-only, and every field inside them is a read-only string.

| Nested attribute | Field | Meaning |
|---|---|---|
| `iam_user_actor` | `arn` | The IAM user's ARN at the time of the request |
| `iam_user_actor` | `iam_user_id` | The IAM user's unique ID |
| `person_actor` | `issuer` | The person's identity provider |
| `person_actor` | `subject` | The person's subject at that identity provider |
| `role_actor` | `arn` | The IAM role's ARN |
| `role_actor` | `role_id` | The IAM role's unique ID |
| `root_user_actor` | `arn` | The root user's ARN |

Two of the actors share a pattern. An IAM user and an IAM role are each described by an ARN paired with a unique ID, though the ID field is called `iam_user_id` for the user and `role_id` for the role. The user's pair comes with a caveat: renaming the IAM user changes its ARN and leaves its ID as it was.

The root user has the smallest shape, since `root_user_actor` holds `arn` and nothing else. It is the only actor with a single field.

A person is the one actor without an `arn` field. `person_actor` names an identity provider in `issuer` and then gives, in `subject`, the person's subject at that provider.